What Claude returned in one call becomes an assistant turn in the next after a per-block conversion. With the Anthropic C# SDK, a LINQ `Select` walks the content of the previous Claude API response, held below in `first`, and the resulting list is assigned to an `AssistantMessageParam`. The expression that turns each response block `b` into a request block is `new ContentBlockParam(b.Json)`.

```csharp
var replyBlocks = first.Content.Select(b => new ContentBlockParam(b.Json)).ToList();

messages.Add(new AssistantMessageParam { Content = replyBlocks });
messages.Add(new UserMessageParam { Content = "Now review the calling code." });
```